An `invalid_client` error from a Google MCP server in Claude Desktop on third-party inference is fixed in three steps. First, in Google Cloud under **APIs & Services → Credentials**, add a new secret to the OAuth client named in the entry's **Client ID**. Second, update **Client secret** in the server's entry with that value. Third, users sign in to the server again on the **Plugins** page.